**Anthropic's advice on traces and agent access**

Anthropic's October 14, 2026 announcement of OpenTelemetry traces on the Claude Platform tied tracing to how much access an agent should be given. It stated: "Trusting an agent with more access starts with tracing its model calls, tool use, and MCP server calls." Anthropic then recommended an order of steps, which was to review the agent's traces first and widen its access as the agent proves reliable.